"Will these two tools do something different now?" asked a volunteer who maintained an agent for a network of amateur weather stations. The agent ran cleanup commands and patched small scripts. It never looked at a screen, yet its shell and editing tools had come tied to the computer use setup.

The February 24, 2025 Claude Platform release addressed that tie. It delivered `bash_20250124`, the bash tool, and `text_editor_20250124`, the text editor tool. Each had the same functionality as its previous version. The change was in their dependency: both were decoupled from the computer use system prompt and became independent of computer use.

For the weather-station agent, the move meant naming the two `20250124` versions and expecting the same capabilities as before. Neither version required a beta header. The `computer-use-2025-01-24` header was required only by the separate `computer_20250124` tool.